`budget` is the enforced spend ceiling of a Claude Managed Agents session, and on Amazon Bedrock it is an optional body parameter of the beta Update Session endpoint, `POST /anthropic/v1/sessions/{session_id}`. An object replaces the budget of a session that was created with one, `null` removes the budget, and omitting the field keeps it. Changes are allowed until the session is terminated. Two limits apply: a session created without a budget cannot gain one, and a removed budget cannot be re-added.

```json
{"budget": null}
```

This body removes the ceiling permanently.